People and access is the group of Admin API sensitive actions that change who has access to a Claude Console organization. By default each needs an access token with the `org:admin` scope. All paths follow `https://api.anthropic.com/v1/organizations`:

```
POST   /invites                                       invite someone
POST   /users/{user_id}                               change a member's role
DELETE /users/{user_id}                               remove a member
POST   /workspaces/{workspace_id}/members             add a workspace member
POST   /workspaces/{workspace_id}/members/{user_id}   change a workspace member's role
DELETE /workspaces/{workspace_id}/members/{user_id}   remove a workspace member
POST   /api_keys/{api_key_id}/enable                  enable an API key
POST   /api_keys/{api_key_id}                         enable it, with "status": "active"
```